The 400 error that tells you to set `allowed_callers: ["direct"]` on Claude's web search tool points to the model. On `web_search_20260209` and later, the default caller is code execution (`["code_execution_20260120"]`). Models that don't support programmatic tool calling require direct calls, and the Claude API rejects the request when the setting is missing. This tool entry includes it:

```json
{
  "type": "web_search_20260318",
  "name": "web_search",
  "allowed_callers": ["direct"]
}
```

Direct calls run without dynamic filtering, the code step that trims search results.